Developer Tamsin has built a tool that lets her company's sales staff look up orders from Claude Desktop, and an Owner has uploaded it for the organization. Before announcing it, she asks IT which laptop settings could stop people from installing it.

Her tool is a desktop extension, a local MCP server packaged as an `.mcpb` file, which Team and Enterprise organizations can upload for members to install from the directory. Three device keys, settings that a device management tool installs on a computer, need checking:

* `isDesktopExtensionEnabled` must not be `false`, because that value prevents new installs.
* `isDesktopExtensionDirectoryEnabled` must not be `false`, because that value blocks installs from the directory, uploaded extensions included.
* If `isDesktopExtensionSignatureRequired` is `true`, Tamsin has to sign the extension.

If the organization's allowlist is on, the extension also has to be added to it.